A QA lead at a CAD plugin company wants the screenshots from each automated test session attached to bug reports, and searches Claude Platform for a place to download them.

The images are on the company's own side. Claude's computer use tool is client-side: the company's application runs each action, and the screenshots, mouse actions, keyboard inputs and files of a session are captured and stored in that environment rather than by Anthropic. To attach them to reports, the test harness saves each image as it captures it.

This design is also why computer use is eligible for zero data retention (ZDR): the application decides where and how the data is kept. Restrictions apply to Covered Models. The images do reach Anthropic during a call, since screenshots and action requests are processed in real time, and retention of those API requests is governed by the API and data retention policy.